# Anatomy of the `review-pr` Command in the PR Review Toolkit

The PR Review Toolkit is a plugin in Anthropic's GitHub repository anthropics/claude-plugins-official that bundles 6 review agents. Its command `/pr-review-toolkit:review-pr`, defined in `plugins/pr-review-toolkit/commands/review-pr.md`, runs a comprehensive pull request (PR) review in which each specialized agent looks at a different aspect of code quality.

The file opens with frontmatter, a block of settings placed above the instructions:

```
---
description: "Comprehensive PR review using specialized agents"
argument-hint: "[review-aspects]"
allowed-tools: ["Bash", "Glob", "Grep", "Read", "Task"]
---
```

Five tools are allowed: `Bash`, `Glob`, `Grep`, `Read` and `Task`. The argument hint names the optional review aspects, which reach the body of the command through `$ARGUMENTS`.

Before any agent is launched, the command tells Claude to work out what there is to review. Claude checks git status for changed files and runs two commands:

```
git diff --name-only
gh pr view
```

The first lists the modified files, and the second shows whether a PR already exists. Claude then identifies the file types involved and decides which reviews apply. The agents themselves analyze the git diff by default, so attention stays on the changes.

The notes at the end of the command describe how the agents operate. They run autonomously and return detailed reports, with findings tied to specific file:line references. Each agent uses a model appropriate to its complexity, and all of them are available in the `/agents` list.